**Q: So I've got an MCP tool that can produce a really big report, and honestly the client won't always want the whole thing. My gut says to send a link instead of stuffing it all into the result. Is that the recommended call?**

Yes. The tool-design reference of the `build-mcp-server` skill, in the `mcp-server-dev` plugin of anthropics/claude-plugins-official, recommends `resource_link` for large payloads or when the client might not need the content, and your report meets both conditions. A `resource_link` is a pointer, shaped `{ type: "resource_link", uri, name?, description? }`, which lets the client decide whether to fetch the content. The alternative is an embedded `resource`, which inlines the full content in the tool result. The reference recommends embedding when the content is small and always needed.